At a game studio, five admins can change how Claude reaches the internal build tools. The studio's identity provider already enforces session rules for other work apps, and the IT lead wants the same rules to cover these five people.

Enabling single sign-on (SSO) for the organization is the recommended step for anyone running MCP tunnels on Claude Platform, a feature in research preview. The reason lies in where the settings live. Tunnels, federation rules and service accounts are all managed in the Claude Console, so the admins who can change them work there. With SSO turned on, the identity provider's session controls are enforced on those admins. The studio's existing session rules then apply to the people who are able to alter its tunnel setup.